**`CLAUDE_CODE_RETRY_WATCHDOG_MAX_USAGE_LIMIT_WAIT_MS`**

`CLAUDE_CODE_RETRY_WATCHDOG_MAX_USAGE_LIMIT_WAIT_MS` is the longest time in milliseconds that one Claude Code request waits for your plan's usage limit, such as the session or weekly limit, to reset. It works with the retry watchdog, `CLAUDE_CODE_RETRY_WATCHDOG`, set, has no cap by default, and requires v2.1.301 or later. A reset further away than the cap makes the request fail at once. The exceptions are when usage credits have room or the API couldn't check them: the request is retried, and it fails if the cap passes before it succeeds.

```bash
export CLAUDE_CODE_RETRY_WATCHDOG=1
export CLAUDE_CODE_RETRY_WATCHDOG_MAX_USAGE_LIMIT_WAIT_MS=3600000
```